**MethodSeal: a methodology fixed in advance**

MethodSeal is a plugin listed in the Claude marketplace. It is meant for people who want to set down how they will do a piece of work before doing it, and then be held to that plan. The listing describes three linked ideas.

The first is pre-registration. The user writes out the methodology ahead of time. The second is the hash-seal: once the methodology is pre-registered, the user seals it, and the files it covers count as frozen. The third is enforcement. A pre-tool-use hook blocks any edit to the frozen files, with one exception, which is a change that has been logged in the open first. Frozen files can therefore still change, but the log entry has to come before the edit.

Two components are named under what the plugin includes. One is called "experiment", which the listing describes as a hashed/sealed experiment workflow framework. The other is a PreToolUse hook, which runs before a tool call. Its timing matches its job, since the check takes place before the edit would be made.

The listing also makes claims about scope and construction. It says MethodSeal works with any model and in any field, so it is not presented as tied to one model or one discipline. It states that the plugin is written in pure Python standard library and uses no network.